**I called `compactBeforeNextTurn()` but no compaction ever happened. When does the runner skip it?**

The Anthropic TypeScript SDK's tool runner (`compact-2026-09-04` beta) can skip a scheduled compaction depending on how the run ends.

If the run ends on a turn that was cut short, for example with `stop_reason: 'max_tokens'`, the pending compaction is skipped with a warning when:

- the turn has tool calls that never ran, or
- the turn can still be resumed, or
- with the resumption beta, the turn's last complete block is thinking, or a server tool's call or result.

Two other endings skip it too. One is `max_iterations` ending the run after a turn with tool calls. The other is a `break` out of your `for await` loop.